**Which evaluation methods need a reference summary?**

*Setting up tests for my Claude contract-summary prompt, and our attorneys haven't written gold-standard summaries yet. What can I measure with them, and what without?*

Three metrics compare Claude's output against reference summaries, so they wait on your attorneys: ROUGE (overlap, mainly recall), BLEU (precision of n-gram matches) and contextual embedding similarity (closeness in meaning). LLM-based grading works differently: a model such as Claude scores each summary against a rubric. Human evaluation relies on legal experts judging the generated summaries.

Before choosing among them, define your success criteria. Production readiness is decided by an empirical evaluation built on those criteria, using a systematic process that combines quantitative and qualitative methods. The results then show you where the prompt needs optimizing.